# Console or Admin API? Connecting a customer's EFS bucket

An Organization Admin on Claude Platform has two ways to connect a bucket that a customer holds under Enterprise Frontier Safeguards (EFS): the Claude Console or the Admin API. Both handle Amazon S3 and Google Cloud Storage.

**The Console route** begins on the Data retention page with **Organization** chosen at the top. **Connect storage**, under **Storage destinations**, opens a dialog box. There you tick **Use this storage destination exclusively for one of your customers** and pick the user profile. The **Create in AWS** or **Create in Google Cloud** step then shows what to pass to the customer. If the checkbox never appears, the choice is made for you: cancel and use the API.

**The Admin API route** is a call to `POST /v1/organizations/external_storage`. The customer's user profile ID goes in a field whose spelling varies by SDK:

| Language | User profile field | Provider field |
|---|---|---|
| HTTP, Python | `user_profile_id` | `provider_config` |
| Java | `userProfileId` | `providerConfig` |
| PHP | `userProfileID` | `providerConfig` |
| C#, Go | `UserProfileID` | `ProviderConfig` |

The provider field takes the `aws` configuration for S3 or the `gcp` configuration for Cloud Storage. The calls match those for customer-owned storage, and so does authentication: use the S3 or Cloud Storage request credential, and leave the onboarding credential for onboarding.

Choosing the API does not remove the Console entirely. It remains the place to obtain what the customer runs, which is a setup file with commands for S3, or a Terraform file with two `terraform` commands for Cloud Storage.

The routes also end differently. After the customer confirms their setup, Console users click **Test setup**, while API users activate the bucket as they would their own.